**Seeing cost, tokens and traces for an agent**

Finding out what a turn cost and how many tokens it consumed requires no setup in the Claude Agent SDK for Python, because both figures arrive on each `ResultMessage`. Sending agent activity to the observability tools a team already operates takes only telemetry configuration, starting with `CLAUDE_CODE_ENABLE_TELEMETRY=1`; nothing is exported until it is switched on. Where the OpenAI Agents SDK offers a built-in tracing dashboard, the Claude Agent SDK emits to the open standard OpenTelemetry.

```python
messages = [m async for m in client.receive_response()]
print(messages[-1].total_cost_usd, messages[-1].usage)
```